# Code review: a Python exporter for remote session transcripts

This function reads the Compliance API endpoint `GET /v1/compliance/apps/sessions/remote/{claude_remote_session_id}/messages`. The helper `get_json` is the author's own and returns the parsed response.

```python
def export(session_id):
    path = f"/v1/compliance/apps/sessions/remote/{session_id}/messages"
    body = get_json(path, {"limit": 1000, "tool_result_max_bytes": 0})
    messages = sorted(body["data"], key=lambda m: m["created_at"])
    partial = [b for m in messages for b in m["content"]
               if b["type"] == "text" and "[…]" in b["text"]]
    return messages, partial
```

**One page only.** A `limit` of 1000 is the maximum per page, and longer transcripts continue. Pass `next_page` back as `page` until it is null.

**Invalid cap.** `0` is not accepted for `tool_result_max_bytes` or `tool_use_input_max_bytes`. Both default to 10000 bytes, and `-1` asks for the server maximum.

**Harmful sort.** Entries already come in transcript position, oldest first by default. `created_at` records a commit time that can tie or invert when writes are concurrent, so the sort should go.

**Unreliable omission check.** In a `user` message of a session returned as the user's chat, a paragraph of exactly `[…]` can stand for omitted words. A user can also type it, and some omissions carry no mark. Test `truncated` instead.

```python
def export(session_id):
    path = f"/v1/compliance/apps/sessions/remote/{session_id}/messages"
    params = {"limit": 1000, "tool_result_max_bytes": -1,
              "tool_use_input_max_bytes": -1}
    messages = []
    while True:
        body = get_json(path, params)
        messages.extend(body["data"])
        if body["next_page"] is None:
            break
        params["page"] = body["next_page"]
    partial = [b for m in messages for b in m["content"]
               if b["type"] == "text" and b["truncated"]]
    return messages, partial
```